Browser automation seemed clever at first. A developer at a fitness equipment maker scripted a login that clicks through **Organization settings** in claude.ai and downloads the audit log export, a CSV of organization events, so an internal pipeline could ingest it daily. The script is fragile, and older events fall outside the file.

For ongoing programmatic use, standardize on the Compliance API. The export is significantly narrower: its lookback window is capped, it is CSV download only, and it can't reach chat, file, or project content. The Compliance API's Activity Feed returns JSON to any key with the `read:compliance_activities` scope:

```bash
curl --fail-with-body -sS \
  "https://api.anthropic.com/v1/compliance/activities?limit=1" \
  -H "x-api-key: $ANTHROPIC_COMPLIANCE_ACCESS_KEY" \
  -H "anthropic-version: 2026-10-21"
```

The response contains `data`, `has_more`, `first_id`, and `last_id`, and the feed can be filtered and paginated. Both Claude Enterprise and Claude Console customers can use it.